Mark Richards, CEO of Presien, a company that uses Claude to reason over construction and mining site data, warned about invented AI output in his field. Anthropic's case study on the company quotes him as saying: "In a safety-critical industry, a hallucinated insight is potentially dangerous."